**`@anthropic-ai/claude-agent-sdk` and `claude-agent-sdk`**

`@anthropic-ai/claude-agent-sdk` is the npm package that provides the TypeScript version of the Claude Agent SDK. `claude-agent-sdk` is the package that provides the Python version. Both let developers build AI agents that work autonomously. The install commands look like this:

```bash
# TypeScript
npm install @anthropic-ai/claude-agent-sdk

# Python
pip install claude-agent-sdk
```

With uv, the Python package is added through `uv add claude-agent-sdk`.